The `@` syntax and the !` syntax both add content to a Claude Code slash command's prompt. Writing `@path/to/file` is a file reference, and it includes that file's contents. An exclamation mark followed by a command in backticks is bash execution: the command is executed and its output is included. The plugin-dev command-development skill shows the two forms side by side:

```markdown
- Files: @path/to/file
- Bash: !`command here`
```